**Finding the Sentry triage example for Claude Managed Agents**

Anyone who opens `managed_agents/sentry` in anthropics/claude-cookbooks looking for Anthropic's Sentry triage agent will find a notice that the code has relocated. The current copy sits in the Claude Quickstarts repository, anthropics/claude-quickstarts, at `claude-quickstarts/managed-agents/sentry`. The folder name changed slightly too: the cookbooks path used an underscore in `managed_agents`, while the quickstarts path uses a hyphen in `managed-agents`. The example that made this move is called Sentry × Claude Managed Agents.